# Worked example: loading a local plugin in Claude Code under managed settings

Priya builds Claude Code plugins at a company that deploys managed settings, which are administrator-controlled settings that can restrict plugins. She meets three different refusals.

**First attempt.** She starts `claude` with `--plugin-dir`, and Claude Code exits:

```text
--plugin-dir is disabled by your organization's managed settings (disableSideloadFlags)
Plugins, custom agents, and MCP servers can only be loaded from sources your administrator has approved.
```

Switching to `--plugin-url` wouldn't help. `disableSideloadFlags` turns off all four flags that load from arbitrary paths: `--plugin-dir`, `--plugin-url`, `--agents` and `--mcp-config`. Her options are to load the plugin from an approved marketplace or to ask the administrator to remove the setting. Had she seen the message in Xcode, for `--mcp-config` or `--plugin-dir`, the request would be to allow Xcode's MCP server.

**Second attempt.** She runs `claude plugin init`, which stops with `Plugins from ~/.claude/skills/ are blocked by your organization's managed settings`. The `skills-dir` source represents plugins loaded from `~/.claude/skills/`, and the same refusal can stop `claude plugin enable`. Her administrator has to add this entry to `strictKnownMarketplaces` or remove it from `blockedMarketplaces`:

```json
{"source":"skills-dir"}
```

**Third attempt.** After the administrator removes `disableSideloadFlags`, she passes `--plugin-dir` with her edited copy of a plugin the company manages. The `/plugin` **Errors** tab shows `--plugin-dir copy of "<name>" ignored: plugin is locked by managed settings`. Managed settings enable or disable that plugin by name, so Claude Code disregards her copy and the flag can't override the policy.